FIFO, LIFO, AVG and FIFO_IMPAIRMENT are four of the cost basis strategies in TRES Finance, and the tres-cost-basis skill in the TRES Finance plugin for Claude Code defines each one. FIFO stands for first-in, first-out and sells the earliest acquired lots first. LIFO, last-in, first-out, sells the most recently acquired lots first. AVG uses the weighted average cost across all lots. FIFO_IMPAIRMENT is FIFO with impairment accounting support.